**Why "latest" and the newest number conflict**

For a museum's audio-guide writer, one coordinator agent hands exhibits to several subagents, and all of them load the same house-style skill. The person who built the coordinator pinned the skill to its newest version number. A colleague who built the subagents wrote `latest`. Both meant the same content, yet after an upgrade from 0.17.0 no session starts.

Self-hosted Claude Managed Agents releases after 0.17.0 began refusing to start sessions when a coordinator and its subagents write one skill's version differently. The written values must match, so even `latest` differs from the newest number.

Choose one value, either `latest` or the number, and use it for that skill throughout. After updating the subagents, point the coordinator to those updated subagents. Teams moving to 0.20.0 from 0.17.0 or earlier should make this check as part of their preparation.